A sub-investigator enrolls a participant who already had eczema at screening. Weeks later it flares badly, and he wonders whether a problem that predates the trial should be reported at all. The customizable example text in section 8.3.4 of the clinical trial protocol template, an asset of the clinical-trial-protocol skill in Anthropic's anthropics/healthcare repository, draws the line at deterioration.

Any medical condition present when the participant is screened is considered baseline and is not reported as an adverse event (AE). However, if the participant's condition deteriorates at any time during the study, it is recorded as an AE. In a protocol using this wording, the eczema noted at screening is baseline, and the later worsening is recorded as an AE. The passage is provided as a guide, so protocol writers may keep it, tailor it to their trial, or delete it if it is not appropriate.